**Requiring one user profile on all inference requests in a Workspace**

A Claude API Workspace can be tied to a single user profile so that inference requests are accepted only when they name it; leaving the profile out, or naming another, gets the request rejected. Two lasting effects come with this. Swapping or removing the profile afterward is not possible, and deleting it has to wait until all Workspaces carrying it are archived. The tie is made with the optional `user_profile_id` parameter of `POST /v1/organizations/workspaces`, shown with a placeholder:

```json
{"name": "Client Project", "user_profile_id": "<user profile ID>"}
```